Payday at Fatima's call center falls on the 5th, so when December ends her agents have worked several days they haven't been paid for. She is the finance manager and wants those labor costs in December's books, along with everything that comes with wages.

The journal-entry skill in Anthropic's finance plugin covers this with its `payroll` type:

```
/je payroll 2024-12
```

The entry accrues salaries for days worked but not yet paid, benefits (health, retirement contributions and paid time off, or PTO) and employer payroll taxes. It also accrues bonuses, but only if applicable, based on the plan terms. The debits go to salary expense, benefits expense and payroll tax expense. The credits go to accrued payroll, accrued benefits and accrued payroll taxes. Fatima should have a qualified financial professional review the entry before it is posted.